**I left hill-climbing running overnight and it sat at a permission prompt. How do I avoid that?**

Allow the eval runner command for the session before you walk away. An unattended round of `/claude-api hillclimb` has nobody watching it, so a permission prompt for the runner can stall the round. The loop handles this up front: before the first unattended round, you are shown the exact runner command and asked to allow it for the session. Later rounds can then launch the eval without waiting on you. Approve that exact command only, because whatever it executes runs under your standing approval.